**Q: I had three calls about the same project this week, and the Meeting.ai notes are long and scattered. Can the Claude plugin fold them into one write-up, or am I stuck copying and pasting?**

The Meeting.ai plugin in the Claude marketplace includes a skill for this, named meeting-ai-edit-notes. One of its listed uses is combining several meetings into a single summary, weekly digest, or project recap, so three project calls could become one recap. The same skill applies when a user wants to edit, rewrite, tighten, or restructure the notes of a single Meeting.ai meeting, which covers overly long notes. Renaming a meeting also falls under meeting-ai-edit-notes.